**A whole column of blanks**

When a project or tag column is empty from top to bottom in a Usage and Cost Analytics API report, ask two questions. Did the request group by that dimension? Does your code look up the value under the stored tag key, the spelling shown in rows, rather than another spelling? Without grouping by project ID, `claude_project_id` comes back `null` everywhere, and without grouping by a tag the same happens to `tags`. Reports by project and project tag are in beta (header `analytics-usage-cost-2026-08-24`).